Some of Samuel's Claude Code cloud sessions run on Anthropic's machines, and others run on his fintech employer's servers. He leads developer tooling and was drafting two sets of instructions for messaging a running session from the terminal, one for each location.

One set covers both. The sessions on company servers use a Claude Code self-hosted environment, in public beta on Team and Enterprise plans, and the CLI follow-up command works the same against them as against Anthropic-hosted sessions:

```bash
claude -p "your message" --cloud <session-id>
```

Wherever the session runs, a developer logged in with `claude auth login` passes the bare `session_...` or `cse_...` ID or the session's claude.ai/code URL. The command posts one message and prints `Sent to cloud session.` on success. Account and policy requirements apply and are listed under "Send follow-ups from the CLI" in the Claude Code docs.